**Token requests refused without a secret**

Suppose the OAuth identity provider behind a managed MCP server demands a pre-registered client and turns down any token request lacking that client's secret. Claude Desktop then needs the secret, which arrives through **Client secret helper script** or, in the Enterprise Admin Console for Google Desktop app clients only, **Client secret**. **Authorization server** and **Client ID** must be entered too, and the registered client must use `http://127.0.0.1:53280/callback` as its redirect URI. These fields belong to the **OAuth** setting **Bring your own client**.